An engineering manager, Tomasz, has one sprint left before his team submits its recipe-planning app to the Claude connector directory. He needs to split the final review among a backend developer, a frontend developer and a designer, and he wants to know which topics to assign.

The connector-directory submission checklist in the `build-mcp-app` skill, part of the `mcp-server-dev` plugin in anthropics/claude-plugins-official, covers eight areas: auth, tool annotations, tool names, widget layout, theming, external links, helper tools and screenshots. The checklist applies to remote MCP apps, which are MCP servers with interactive widgets rendered inline in chat, and it calls each item a hard review criterion. Tomasz gives auth, tool annotations, tool names and helper tools to the backend developer, theming and external links to the frontend developer, and widget layout and screenshots to the designer.